`Anthropic::Client.new` creates the client that the Anthropic Ruby SDK uses to call the Claude API. Its `api_key` argument takes the API key. The default value is read from the `ANTHROPIC_API_KEY` environment variable, so the argument in this example only spells out the default and can be left off.

```ruby
anthropic = Anthropic::Client.new(
  api_key: ENV["ANTHROPIC_API_KEY"]
)
```